**Summarizing only part of a Claude Code conversation**

A Claude Code user sometimes wants a summary of part of a conversation without summarizing the whole thing. Version 2.1.32, from February 5, 2026, made that possible through the message selector, where it added a new entry for partial summarization. The entry is labeled "Summarize from here".